**`client.beta.environments.work` (Anthropic Python SDK, beta)**

`client.beta.environments.work` is the beta resource for an environment's work queue in the Anthropic Python SDK. Its eight methods are `retrieve`, `update`, `list`, `ack`, `heartbeat`, `poll`, `stats` and `stop`, and each one calls a route below `/v1/environments/{environment_id}/work`. Both `retrieve` (GET) and `update` (POST) target `/v1/environments/{environment_id}/work/{work_id}` and return a `BetaSelfHostedWork`, the type for one work item. `list` returns `SyncPageCursor[BetaSelfHostedWork]`. Below, `client` is an SDK client and `params` holds request parameters.

```python
work = client.beta.environments.work.retrieve(work_id, environment_id=environment_id)
work = client.beta.environments.work.update(work_id, environment_id=environment_id, **params)
page = client.beta.environments.work.list(environment_id, **params)
```